Data residency for a CMEK external key config managed with the Anthropic Terraform provider has exactly one available value, `"us"`. Changing the setting is possible only until some workspace takes the key as its `external_key_id`, and archived workspaces count as well as active ones. From then on Terraform will plan an update that the API rejects, causing the apply to fail. The setting is the optional `geo` argument of `anthropic_external_key`.

```terraform
resource "anthropic_external_key" "example_external_key" {
  geo = "us"
  provider_config = {
    aws = {
      kms_arn = "arn:aws:kms:us-east-1:111122223333:key/abcd1234-5678-90ab-cdef-000011112222"
    }
  }
}
```